**Is there anything in the Claude marketplace for pulling financial data on publicly traded companies? I'd like the numbers to be tied to where they came from.**

Yes. Fiscal.ai is a plugin listed in the Claude marketplace, at claude.com/marketplace/plugins/fiscal-ai. Its listing describes it as "Source-linked public-company financial data and research through the production Fiscal.ai MCP." That description makes three points. The coverage is public companies, the offering includes research as well as financial data, and both are described as source-linked, which is the property you asked about. The data and research are delivered through the production Fiscal.ai MCP, and the listing page has an "Add to Claude" link.